**Decision guide: can you validate this marketplace, and with which endpoint?**

The Plugins API has two endpoints for checking plugin marketplace content before it synchronizes into claude.ai. Work through four questions before calling either one.

**What kind of organization are you in?** The Plugins API is offered to Claude Enterprise organizations and no others. If yours is a Claude Platform (Claude Console) organization, or has HIPAA readiness enabled, the API is unavailable and neither endpoint is an option.

**Where does the marketplace live?** For a public GitHub repository, call Validate Plugin Marketplace Repository at `POST /v1/organizations/plugin_marketplaces/validate_repository`. It tells you whether the marketplace would synchronize, and it does so without connecting the repository or storing anything. For a `.zip` of the marketplace directory, call Validate Plugin Marketplace Archive instead.

**Which key do you hold?** The repository endpoint takes an Admin API key scoped to `read:plugins` or `write:plugins`. Either one is enough, so a read-only plugins key can run the check. A key with only `read:org_audit` or `read:compliance_org_data` is not accepted.

**How many checks do you need?** An organization gets 10 validation requests per minute, and the repository and archive endpoints draw on that same allowance. Six repository checks and four archive checks in one minute use it up, so alternating between the endpoints does not raise your throughput. Every repository validation request is also counted against the 300 requests per minute that Plugins API `GET` requests share, even though the validation itself is a `POST`.